**Q: Short version please: if a Claude API route has no IAM action on Claude Platform on AWS, is it just open to any authenticated caller?**

No, it is closed to everyone. Claude Platform on AWS controls access through AWS IAM, and each API route it supports is tied to an action in the `aws-external-anthropic` namespace. For example, `POST /v1/messages` maps to `CreateInference`, and `GET /v1/models` maps to `ListModels`. That mapping also marks the limit of what the platform serves. A public Claude API route with no mapped action is not available on Claude Platform on AWS, and the gateway denies requests to it. Before you write code against an endpoint, confirm that its method and path have an IAM action assigned.